**Why pages of one MCP list can go stale at different moments**

Suppose a client receives the first page of a tool list and fetches the second page a minute later. Even with identical lifetimes, the second page turns stale a minute after the first. The reason lies in the Model Context Protocol (MCP) caching rules, version 2026-07-28: timing for each page starts from its own arrival, not from the arrival of the first page. The lifetime, in milliseconds, travels separately on each page response in the field named `ttlMs`, which is a freshness hint and not a guarantee that the data stays unchanged.